A product manager's agent must connect to two remote tool servers. One issued her team a fixed token; the other uses OAuth tokens that expire. Her engineer needs to know how to store each.

A Claude Managed Agents vault, where third-party credentials are registered once for use in sessions, has two credential categories for MCP servers, both keyed by `mcp_server_url`.

For the fixed token, the engineer uses `static_bearer`, which holds a single `token`.

For the expiring one, he uses `mcp_oauth`, which holds an `access_token` and `expires_at`. Adding the optional `refresh` block lets Anthropic refresh the token automatically. Its `token_endpoint_auth.type` takes one of three values: `none`, `client_secret_basic` or `client_secret_post`.

In both categories the secret values are write-only and are never returned after they are stored.